A team that prefers to watch Claude activity from within its existing security or compliance tools can look for an integration, since platforms in that field have built them on the Claude Compliance API. That API, offered to Claude Platform customers in Claude chats and to Enterprise plan organizations, supplies chat data, file content, and activity feed events from across an organization's Claude deployments.